**If the old messages are gone, how can later reasoning still match?**

Thinking blocks on `claude-opus-5-5` and other models with preserved thinking are validated against the conversation they came from. Removing twenty early messages and putting a summary there looks like a mismatch. One kind of replacement is tolerated, however: a summary that the Claude API itself produced through compaction, which is in beta under the header `compact-2026-09-04`. That tolerance is why reasoning in the turns you retain after the summary can remain usable. The validation that makes this allowance is called the prefix check.